# A leftover setting that points at the office package mirror

At Kofi's company, every repository carries an `.npmrc` file that sends downloads through the team's own mirror. He copied the usual project skeleton into a plugin that starts its server with `npx`, then ran **Validate** in the developer portal for the Claude plugin directory. The file blocked his submission.

The rule covers any plugin that runs a package install or uses a package launcher, a command such as `npx`, `bunx` or `uv run` that downloads a package and runs it. Such a plugin must not include a package-manager configuration file that sets a registry, index, proxy or other package source, such as `.npmrc`, `bunfig.toml` or `uv.toml`. With a launcher, the file blocks. With a package install, the plugin is held for a reviewer under **Install may use a custom registry or package source**. Kofi deletes the file from the plugin.